**`ant beta:worker run` versus the SDK worker in a session image**

`ant beta:worker run` is one possible entrypoint for a per-session container in self-hosted Claude Managed Agents, but the `ant` CLI worker doesn't mount memory stores. For sessions with stores, build the image around the Python, TypeScript or Go SDK worker and keep `ant beta:worker poll --on-work` (or the SDK poller) on the host. The entrypoint's central call in Python is:

```python
await EnvironmentWorker(client, workdir="/workspace").handle_item()
```

It reads the session, work and environment IDs from the `ANTHROPIC_*` variables. The per-session secret comes from `ANTHROPIC_WORK_SECRET` or an explicit `work_secret=` / `workSecret` / `WorkSecret`.